A laundromat's chat helper on claude-sonnet-5-6 reserves washers by calling `reserve_machine`. Now and then the function throws an error: the machine number came in as the text `"2"` where the code expected the number `2`, or the start time never arrived at all.

These are malformed tool arguments. Without strict mode, Claude might return a value of an incompatible type or leave out a required field, and the function being called then breaks with a runtime error. Strict tool use on the Claude API exists for this problem. It makes tool inputs follow the tool's JSON Schema.

The fix is to add `"strict": true` to the `reserve_machine` definition, give the machine number a numeric type in `input_schema`, and list both fields under `required`. When the stop reason is `tool_use`, the arguments then arrive correctly typed, with the required fields present.